**Did the tool runner lose compaction altogether in `anthropic` Python 1.x? I can't see `compaction_control` anymore and I'm worried about long conversations.**

Compaction is still available, but it now happens on the server. The 1.x SDK removed client-side compaction and its `compaction_control` argument from `client.beta.messages.tool_runner()`. A pair of arguments replaces it. `betas=["compact-2026-01-12"]` opts in to the beta, and `context_management` carries an `edits` list containing a `compact_20260112` edit.

```python
runner = client.beta.messages.tool_runner(
    ...,
    betas=["compact-2026-01-12"],
    context_management={"edits": [{"type": "compact_20260112", "trigger": {"type": "input_tokens", "value": 100_000}}]},
)
```

The `trigger` value plays the role of your old `context_token_threshold`, with an API minimum of 50,000. If your own loop rebuilds `messages`, append each full `message.content` so the compaction blocks are kept.